Detailed findings with severity ratings and actionable remediation steps are the output promised for every one of four codebase analysis tools: one for architecture analysis, one for security scanning, one for compliance auditing and one for SQL security. The promise comes from a listing in the Claude plugin marketplace, where these four make up the core tools of the Opsera DevSecOps plugin.